**Just created a workspace, listed its rate limits through the API, and `data` has nothing for the models we call. Do I have to configure limits before any exist?**

No, the limits already exist at the organization level. By default, the workspace list endpoint of Claude's Rate Limits API returns only overrides, meaning values stored specifically for that workspace. A group that's missing has no override and inherits the organization's limit. To see inherited values, query the organization endpoint or pass `include_inherited=true`. In the Python SDK:

```python
client = anthropic.Anthropic()

for entry in client.organization.workspaces.rate_limits.list(
    "wrkspc_01JwQvzr7rXLA5AGx3HKfFUJ",
    include_inherited=True,
):
    for limit in entry.limits:
        print(f"{limit.type}: {limit.value} ({limit.source.type})")
```

A `source.type` of `organization` marks an inherited value, and `workspace` marks a stored override.